Equal judged quality with 31% fewer agent turns and 21% fewer output tokens: that was Claude Opus 5.5's result against Claude Opus 5 in an agentic coding comparison where each model was set to high effort. Because the setting was the same for both, the newer model did more with less without any change in effort level. The comparison came from the agentic coding suite of trading firm Optiver, an eval whose results vary more between runs, as reported in Anthropic's article "How to evaluate new models: four best practices from six teams."